**Q: Apollo plugin, which skills come with it?**

Three. The Apollo plugin for Claude Code and Cowork ships these skills, and each one chains multiple Apollo.io APIs into a complete workflow:

- `/apollo:enrich-lead` takes a name, LinkedIn URL or email and returns a full contact card with email, phone, company intel and next actions.
- `/apollo:prospect` takes a plain-English description of your ICP (ideal customer profile) and returns a ranked table of enriched decision-maker leads.
- `/apollo:sequence-load` finds leads, enriches them, and bulk-loads them into an outreach sequence, handling deduplication and enrollment.

All three use people enrichment, which consumes Apollo credits.